**Q: Someone edited an entry on our organization's IP allowlist. The Claude Compliance API shows me the new range, but can I see what it was before?**

Yes, if the range itself was edited. In the Compliance API activity feed (`GET /v1/compliance/activities`), an update to an organization IP restriction is recorded as an `org_ip_restriction_updated` activity. Its optional `previous_ip_range` field holds the IP range as it stood before the change, while `ip_range` holds the range as it is after the change, for example "192.0.2.0/24".

`previous_ip_range` is absent unless the range itself was changed. An update that only turned a range on or off, or only turned the whole allowlist on or off, has no earlier range to report, so your code should treat the field as optional.

```
GET /v1/compliance/activities?activity_types[]=org_ip_restriction_updated
```